**Pull request reviews without workflow files**

Getting Claude's reviews on GitHub pull requests doesn't have to involve committing a workflow file to each repository. When the review itself executes on Anthropic infrastructure, the repository needs no such file, and setup happens through the claude.ai admin settings, handled by an Owner or Claude Ship admin. The Claude Code feature that works this way is Code Review.